**Q: Before I clone it, what's the AskUserQuestion HTML previews demo for the Claude Agent SDK built with?**

It has a Node server and a React front end. The server, `server.ts`, is a Node.js HTTP server that uses the `ws` library for WebSocket communication and `tsx` to execute TypeScript. It calls the Claude Agent SDK's `query()` function and translates the SDK's stream events into status updates.

On the client side is a React 18 app built with Vite. Two libraries handle content there: DOMPurify sanitizes the preview HTML attached to options from `AskUserQuestion`, the tool Claude uses for clarifying questions, and react-markdown renders Claude's text output. You'll find the project under `ask-user-question-previews` in the anthropics/claude-agent-sdk-demos repository.